To send a question to the research agent that Anthropic's claude-cookbooks repository deploys on Modal, a client puts it in the `prompt` field of a JSON body and POSTs it with a bearer token and a JSON content type. The cookbook does this with `curl -N -X POST`, using `demo-1` as the session ID:

```bash
curl -N -X POST "$MODAL_URL/sessions/demo-1/messages" \
  -H "Authorization: Bearer $MODAL_TOKEN" \
  -H 'Content-Type: application/json' \
  -d '{"prompt":"What are the latest AI agent trends?"}'
```

The variables stand for the deploy script's printed URL and token, and the general path is `$MODAL_URL/sessions/{session_id}/messages`.